The Claude marketplace listing for Public Holdings, the connector that brings a Public investment portfolio into Claude, makes two claims about trading costs. The first is that there are no commissions. The second concerns rebates: the listing says that users "can earn rebates on every stock and ETF options contract" they trade.